A shell script that writes release notes for a furniture-design app gets answers from Claude, so it looked finished. Then the developer realized its requests were going out on an older credential from a side project, despite these lines at the top:

```bash
export ANTHROPIC_GOOGLE_CLOUD_PROJECT="my-project-id"
export ANTHROPIC_GOOGLE_CLOUD_WORKSPACE_ID="wrkspc_01AbCdEf23GhIj"
```

The script calls `ant`, a command-line tool that can stand in for an SDK with Claude Models on Google Cloud (Anthropic managed). The symptom matches an `ant` version that has no support for this offering. Such a version disregards the `ANTHROPIC_GOOGLE_CLOUD_*` variables, and one of two things follows. It sends the request to the Claude API using any other credential that has been set up, as happened here, or it fails with an authentication error. Installing or updating `ant` to the latest version is the fix.